**Does `anthropic[bedrock]` cover Claude Platform on AWS?**

*It's all AWS, so I figured one install and one client class would do. Am I right, and is there anything else to configure?*

Claude Platform on AWS has its own client and its own extra in the Anthropic Python SDK. The class is `AnthropicAWS`, and it is in beta. The `bedrock` extra serves the two Amazon Bedrock clients, `AnthropicBedrockMantle` and `AnthropicBedrock`.

```bash
pip install "anthropic[aws]"
```

You also supply a workspace ID, in one of two ways: pass `workspace_id` to the constructor, or set the `ANTHROPIC_AWS_WORKSPACE_ID` environment variable.

```python
from anthropic import AnthropicAWS

client = AnthropicAWS(workspace_id=...)
```

Replace the `...` with your own workspace ID.